**Q: Am I right that when the Cognee Memory plugin saves something for good, I can label it as being about me, the project or the agent?**

Yes. In the Cognee Memory plugin for Claude Code, the cognee-remember component stores data permanently in the Cognee knowledge graph, and it accepts a data category with three possible values: user, project or agent. The category tags the stored data with the correct `node_set`, the label that makes filtered retrieval possible later. A fact about a codebase, for instance, could be saved under the project category. The plugin's cognee-recall component can then filter its results by those same three categories.